**`allowedPluginMarketplaces` entry after the Salesforce beta**

`allowedPluginMarketplaces` is the key in a Claude Desktop managed configuration or bootstrap response that holds plugin marketplace entries. When an organization moves from Salesforce's beta (MCP server URL ending in `headless-360`), the admin changes the Salesforce entry there to the current values:

```json
{
  "source": "github",
  "repo": "salesforce/salesforce-skills",
  "ref": "claude-prod-ga"
}
```

With these values the marketplace stays **available** and each user installs the plugin once. Installing on every device without user action instead requires a full 40-character commit SHA as the ref and the installation preference `auto_install`.